**Getting global, regional and occupational views of Claude usage**

Side-by-side comparisons of Claude usage between regions, profiles of countries and subregions, breakdowns by occupation and by task, and patterns of usage worldwide are all available through a single plugin for Claude. Access is read-only, and the underlying data is a public dataset that tracks how Claude is used. The plugin offering these views is the Anthropic Economic Index plugin.